**Q: I'm new to all this. I want customers to book appointments with us through WhatsApp, and someone told me to look at "Flows." Can a Claude plugin help me design that?**

Yes. Automations.app's WhatsApp Business Skills plugin, which is listed in the Claude marketplace, has a skill for it called `whatsapp-flows-design`. The listing says that this skill designs WhatsApp Flows for three uses: appointments, lead qualification and structured customer intake. Appointments, your case, is the first use named. The same skill would apply if you later wanted a Flow that qualifies leads or one that takes in customer information in a structured way.